Tomás administers Claude Enterprise for a retail chain and wants to retire one model and bring another into use. When he tries to save the removal, Claude prompts him about the merchandising team's starting model instead of saving.

He is working under Model access in Organization settings > Models, where each model is turned on or off for the organization:

1. To enable a model, switch its toggle on, then click the role dropdown and select the roles that can access it.
2. To disable a model, click the role dropdown and deselect the roles before switching the toggle off.
3. Click "Save."

The prompt appears because a custom role uses the model being disabled as its default, the model that new conversations start on. Tomás has to change that role's default before the change can be saved.